**Questions and answers on Mem0 for Claude: uses, scopes and tools**

**What is Mem0 said to be good for?**
Mem0 is a memory integration on the Claude marketplace. Its listing gives three concrete examples: a coding assistant that remembers codebase conventions, a support agent that recalls customer history, and a research workflow that builds context over weeks. It adds a broader case as well, which is any use where Claude otherwise resets back to zero.

**How are the memories scoped?**
A scope is the unit to which a memory is attached. Mem0 memories are scoped per user, agent or session, which makes three options in all.

**How many tools does the integration provide?**
It provides 11.

**Which tool names mention memories?**
Seven do. They are `add_memory`, `search_memories`, `get_memories`, `get_memory`, `update_memory`, `delete_memory` and `delete_all_memories`.

**What are the other four tools called?**
Two have "entities" in their names, `list_entities` and `delete_entities`. The last two on the list are `list_events` and `get_event_status`.

**Is Mem0 presented only for coding work?**
No. Coding assistants are one of three named examples, next to support agents and research workflows, and the listing's general case is not tied to a particular field. The tool list and the three scopes (user, agent and session) are stated once for the integration as a whole.